**What to keep when building on the multi-agent recipe**

A developer reusing the Claude Cookbook's June 2026 async multi-agent orchestration recipe in Python supplies the task and the domain tools, and keeps a small set of parts from the notebook. Message passing between agents comes from the `Hub` class, and running an individual agent comes from the `run_agent` function. The choice of runner depends on the pattern: a team with a fixed number of agents uses `run_team`, and a lead that creates helpers while it works uses `run_spawn_lead`.